Greetings from a vehicle insurer's Python chatbot keep listing a product the company dropped, and the developer cannot find which paragraph of the Claude API prompt mentions it. Anthropic's car insurance support example avoids this hunt by writing a separate prompt part for each task. The "Greeting and general guidance" task gets its own constant in `config.py`, shortened here:

```python
STATIC_GREETINGS_AND_GENERAL = """
<static_context>
About:
...
Acme Insurance offers the following products:
- Car insurance
- Electric car insurance
- Two-wheeler insurance

Business hours: Monday-Friday, 9 AM - 5 PM EST
Customer service number: 1-800-123-4567
</static_context>
"""
```

Inside the `<static_context>` tags are an about blurb, the product list, business hours and a customer service number. Debugging gets easier because individual parts can be adjusted quickly: a wrong product in a greeting points to one list in one constant. Car insurance and electric car insurance information are written as separate parts in the same way.